**Recommendation compared with decision in the claude-for-manufacturing intake form**

The intake form contract in the claude-for-manufacturing plugin separates the advice of the `customer-inquiry-intake` skill from the ruling of a human estimator on whether to bid a request for quote.

| | Recommendation | Decision |
|---|---|---|
| Field | `recommendation` | `bid_decision_state` |
| Values | `bid`, `no_bid`, `partial` | `draft`, `confirmed`, `declined` |
| Origin | Roll-up of each line's `line_recommendation` | Moved out of `draft` only by an estimator |
| Companion fields | `recommendation_reasoning`, `constraint_violations` | `bid_decision_by`, `bid_decision_at`, `bid_decision_basis` |

The value `partial`, available from contract version 7, means some lines are bid and some are not. A recommendation is never a decision. Once set, it must come with its reasoning and with `constraint_violations`, each giving the constraint, requested value, plant capability, source and `is_hard_disqualifier`.

A recommendation does not wait for the customer. While any question is open, `recommendation_provisional` is true and `would_change_recommendation` is required. That list gives each open question, the line it affects (or `all`), and what the line's recommendation turns into under which answer.

The decision waits for a person. What the skill produces is always `draft`, and Chain 1 (RFQ to quote) gates on this state before the handoff. Once the state leaves `draft`, the form must show which estimator ruled, when, and the basis: the recommendation for the inquiry and for each line as it stood at `bid_decision_at`. If later re-scoring changes the recommendation and the confirmation lapses, `bid_decision_reset` records what changed and when.

The consuming skill, `quote-build`, reads `bid_decision_state` and does not infer approval from context. It quotes a `draft` form only when the estimator says so in the run, and the quote then notes that it proceeded on an unconfirmed recommendation.